A release went wrong overnight, and Tomasz, who manages site reliability at Acme, wants a colleague on the train to start the investigation from her phone without typing much. He also wants her to read the request before anything runs.

He sends her a prefilled Claude Code link:

```text
https://claude.ai/code/new?repo=acme/web-gateway&mode=plan&q=Find%20why%20the%20deploy%20failed
```

Tapping it opens the new-session page of the Claude mobile app. The GitHub repository `acme/web-gateway` is selected through `repo`, Plan mode (one of Claude Code's permission modes) is on through `mode=plan`, and the text "Find why the deploy failed" sits in the prompt box through `q`. The page is ready for her to review and send. If her phone doesn't have the Claude app, the link opens in the browser instead, and `mode` is ignored there.